Moving traffic to a fresh cloud project would cost a fleet-maintenance app weeks of rewiring. The project that handles its non-qualifying customers is already linked to the company, and nobody has signed the new terms yet. The lead developer wonders whether that project can stay where it is.

It can, because the company hasn't accepted the Platform Zero Data Retention terms. On Claude Models on Google Cloud (Google managed), a company in that position can skip creating a new project and ask its Anthropic account team to keep zero data retention (ZDR) off the linked project that its non-ZDR requests use.

Two conditions come with this option. The whole project then has to meet the 30-day data retention requirement of the models it uses. The company also has to wait for the account team's confirmation before accepting the terms, since it can't undo ZDR on this platform.